A project lead enforces a strict commit message format. She sees that commits from Claude's remote runs end with an extra line pointing to claude.ai, and she has been editing those lines out by hand.

That line is a git trailer. In a cloud session, Claude Code instructs Claude to add `Claude-Session: <url>` to commits, where the URL links back to the session so a reviewer can open the run behind the change.

To turn off the trailer instruction, she sets `attribution.sessionUrl` to `false`. The setting has to be in a settings file that the cloud session reads.

Claude Code cloud sessions are available on Pro, Max, Ultra, and Team plans, and for Enterprise users with a seat that includes Claude Code.